**Finding out which organization setting changed**

A change to the organization's name, its capabilities or its content-redaction setting is described in the Claude Compliance API by an entry typed `name`, `capabilities` or `redact_content`. Those are three of 190 entry kinds that can appear in an array called `updates`. To retrieve them from `GET /v1/compliance/activities`, look for the activity that owns the array, `ClaudeOrganizationSettingsUpdated`, then inspect each entry's `type`.

```
GET /v1/compliance/activities?activity_types[]=claude_organization_settings_updated
```